Babak, who administers Claude for a logistics company, wrote a script that visits laptops now and then to gather records of past tasks. It keeps coming back with gaps wherever an employee has cleaned up old sessions.

The script collects `audit.jsonl`, the session audit log that Claude Desktop on third-party (3P) writes for sessions in the Claude tab that run on the device. The app deletes the file with its session. By default a session stays until the user deletes it, so the log lasts only as long as the user keeps the session. The app also doesn't send the file off the device.

To retain an audit trail, Babak should use the OpenTelemetry export to his own collector. That export goes to the organization's collector, not to Anthropic, and it identifies the user directly.